**Q: If the known-systems table in Claude for Manufacturing says a system is Tier 3, I can take that as settled and skip looking for an MCP server, right?**

No. The registry in the `custom-connector` skill's `known-systems.md` describes itself as "a starting point, not an answer." It never replaces the Tier 1 and Tier 2 search laid out in `access-ladder.md`, which looks for a vendor or community MCP server for the system. If that search finds one, the find outranks whatever tier the registry has written down. Be careful in the other direction too: when a row says "Tier 2 seen," it names a candidate to evaluate, not one to trust. The CData community MCP noted for Epicor Kinetic is one such entry.